**Which attributes on a Managed Agents turn span tell me which agent ran?**

Look at the `anthropic.session.turn` span, the OpenTelemetry span that the Claude API emits for each turn of a Managed Agents session. A turn is the work an agent does on a session thread for one trigger, such as a message. Its `gen_ai.operation.name` is `invoke_agent`. Four string attributes identify the agent that runs the turn's thread: `gen_ai.agent.id` holds its ID, `gen_ai.agent.name` its name, `gen_ai.agent.description` its description, and `gen_ai.request.model` its model. An agent without a description produces a span without `gen_ai.agent.description`. Advisor threads are the exception: there the ID and description are missing, the name is `anthropic.advisor`, and the model is the advisor's.